Tomás is mapping columns for a support dashboard at a company that makes grant-writing software. He has a customer record back from Anthropic and needs to know what each value means before labeling it.

The record is a Claude API user profile, as returned by `POST /v1/user_profiles`. Its `external_user_details` object holds what his own platform stated about the customer, unverified by Anthropic:

- `account_status`: the account's status on the platform, one of `active`, `suspended` or `blocked`.
- `entity_type`: `individual`, `business`, `non_profit` or `government`.
- `country`: an ISO 3166-1 alpha-2 code, such as `US`.
- `email_hash` and `name_hash`: hashes of the email address and name, computed by the platform.
- `onboarded_at`: when the entity opened its account with the platform, in RFC 3339 format (UTC).
- `reference_id`: the platform's own reference for the entity.

Each is `null` until supplied. The legacy `user-profiles-2026-03-24` and `user-profiles-2026-08-18` beta headers omit the object.